**Why an approved floor layout may still not be saved**

A user can say yes to every machine match and still see the rows held at `proposed`. The missing piece in that case is a name or role for the confirmation, which must be given by the user and is never pulled from the account. Until it arrives, nothing is saved and the question is repeated. This requirement is step 5 of the floor-view setup in Claude for Manufacturing's `daily-production-report` skill.